**Q: If I register a host for one command in srt, does that beat my global deny list?**

No. In Anthropic Sandbox Runtime (srt), `SandboxManager.registerCommandNetworkLists` gives a single invocation an allow list of its own, in addition to the configured one, but that list comes late in the order of evaluation. A `network.deniedDomains` match denies first, a `network.allowedDomains` match allows second, and `network.strictAllowlist` denies third. Only after those three steps does srt consult the list registered for the id that the connection presents. A per-command entry therefore never overrides a configured `deniedDomains` entry, and under `strictAllowlist` it is ignored entirely. A host that is both denied in the configuration and registered for one command stays blocked.